**The user told my coordinator which folder to use ten messages ago. Subagents inherit that history, right?**

They don't. In a Claude Managed Agents (beta) multiagent session, each subagent runs in its own thread, an isolated event stream with a separate conversation history, and it sees none of the coordinator's conversation. What the agents do share is the container and its filesystem, so the folder is reachable, but the subagent will not know about it unless the task says so. Every delegated task therefore needs to be self-contained: include the input and output paths, the constraints that apply, and the format the report should take. A concurrency review task, for instance, should name the changed files, the invariants that must hold, and a file:line format for findings.